**Q: So Claude for Word settles which of its redlines stay in the document, and I just get the finished version?**

No, that decision stays with you. Under the editing and redlining experience that Anthropic announced on December 16, 2026, each edit Claude makes in tracked changes mode comes back as a tracked change, also called a redline. Claude for Word lists those changes in one place, and you review them there. The choice is made change by change: you accept or reject each one yourself. When Claude has worked through a counterparty's markup, for example, you can accept some of its edits and reject others.